**When is logging to stdout acceptable in an MCP server?**

Whether a Model Context Protocol (MCP) server can print logs to standard output depends on how it communicates. If it is STDIO-based, the answer is never: text on stdout corrupts the JSON-RPC messages, so logs go to stderr or to files (in TypeScript, through `console.error()` or a logging library). If log lines on stdout leave the server's responses untouched, there is no problem, and that is the case for HTTP-based servers, whose HTTP responses are unaffected by standard output logging.